**Audit memo: sorting three unattended jobs for Claude API batch processing**

Prompt caching is already enabled on all three jobs below. The next-largest saving that costs no quality on unattended work is batch processing, which returns results asynchronously and bills all of a request's tokens at 50% off. Each job was checked for eligibility.

**Job 1: overnight tagging of product listings.** Each listing takes one request and one response, with no tools. *Finding: batch it.* A scheduled job of this shape is the intended case.

**Job 2: dependency cleanup running as Claude Managed Agents sessions.** No one watches it run, but batch processing is not offered for Managed Agents sessions. *Finding: ineligible.* Savings here must come from other levers.

**Job 3: changelog writer that calls tools to read commits and linked tickets.** A request in a batch is single-shot: there is no opportunity to execute a tool partway through and feed the result back to Claude. The job cannot be batched as built. It might be flattened, meaning our code fetches the commits and tickets beforehand and places them in one request. *Finding: prototype and measure.*

Two points from the worked example in Anthropic's cookbook frame that prototype. The flattened batch version there ran at about half the cost of the interactive configuration. It also held its pass rate less firmly, because flattening is an architectural change that alters how the model reasons through the task. In addition, prompt-cache hits are best-effort when requests run concurrently inside a batch, so the forecast should not assume every request reads from cache.

**Action:** move Job 1 now, leave Job 2 in place, and compare both versions of Job 3 on our evaluation set before switching.